Setting `server_timeout_minutes` to a value from 15 to 29 is the guidance for Resumable Messages (beta) on Claude Models on Google Cloud (Anthropic managed). The field sits at the top level of the request, needs the beta header `resumption-2026-10-08`, and in general accepts integers from 15 to 60. The narrower range lets the turn pause before the 30-minute point, after which a request on this platform can end with no resumption token to continue from.

```json
{
  "server_timeout_minutes": 25
}
```

A pause is not certain to include a token, since other conditions can prevent one.